**Questions and answers: when more AI output helps defenders, and when it doesn't**

These answers draw on Anthropic's post "Preparing your security program for AI-accelerated offense."

*Can a model really look at every security alert?*
Anthropic says a well-scoped triage agent, meaning a model that performs the first-pass investigation of alerts, can reach 100% coverage. Human analysts might look only at alerts above a given severity threshold. The agent can investigate each one and produce a structured disposition, which a person may accept, reject or escalate.

*What makes such an agent work?*
The post names three ingredients. The model gets a minimal tool set (query, think, report). It chooses its own investigation strategy. Its output is measured against operational metrics.

*Does a model have to wait for an alert?*
No. The kind of agent that can find vulnerabilities in source code can also hunt proactively through an organization's telemetry, looking for misconfigurations and indicators of compromise. Anthropic notes that this hunt can run on the same cadence as the external attack-surface scan.

*Should a team send everything a scan finds to the upstream project?*
Anthropic advises care. For anyone scanning dependencies, open-source projects or vendor products and reporting findings upstream, the quality of the reports determines whether anyone acts on them.

*Why is volume a problem there?*
Open-source maintainers are already receiving low-quality automated reports in large numbers, and many have started ignoring whatever looks AI-generated. More reports without more signal make the situation worse for everyone, and the post counts the person reporting among those harmed.